**Q: My Claude Managed Agent is a good generalist, and I just want several of it working side by side. Must I save a duplicate agent first?**

No duplicate is needed. Put `{"type": "self"}` in the roster, and the coordinator can spawn copies of itself, each in its own thread with a fresh context window. The Python `multiagent` value (beta):

```python
multiagent={
    "type": "multiagent_20261001",
    "subagents": {"type": "enabled", "predefined_agents": [{"type": "self"}]},
    "workflows": {"type": "enabled"},
}
```

A roster allows at most one `self` entry, and that one entry can be spawned many times. It's listed under the coordinator's own name, and you shouldn't name any agent `self`. Copies see none of the coordinator's conversation, so each task has to carry the paths, constraints and report format that it needs.